**My March export was refreshed in April according to its timestamp, and the rows sum to the total exactly. Can I archive it as final?**

Neither sign proves that the month is complete. The Usage and Cost Analytics API, in beta with the header `analytics-usage-cost-2026-08-24`, has no fixed date that marks a month as final, and usage and cost can change later under its data freshness rules. A month can be incomplete even when its rows add up and `data_refreshed_at` falls after the month's end. That timestamp is `dataRefreshedAt` in the Java and PHP SDKs and `DataRefreshedAt` in C# and Go. Expect that a later request for March may return different figures.